A first-time contributor adds a check that rejects, during planning, a configuration that always failed when applied. The automated compatibility run turns red, and he assumes his change is dead.

REVIEW.md for the Anthropic Terraform provider explains the result. The `breaking-changes` job knows nothing of the two allowed cases, an error moved from apply to plan and a break that comes with a state migration. It has no allowlist, so it is often red on them. Because the job never applies, it cannot tell that the apply failed on the base branch, and it reports a moved error as `rejected`.

Reviewers are told to read the job's findings. A red run does not necessarily mean a break, and a green run does not mean that an allowed case's conditions hold. The contributor's pull request has to show those conditions itself.